`ant apply --upgrade` re-resolves every skill that your files reference by GitHub URL. In the `ant` CLI, which manages Claude API resources from files, such a reference has the form `https://github.com/<owner>/<repo>/tree/<branch>/<dir>`. The command downloads and uploads that directory and stores the resolved commit in the `claude-lock.json` lockfile. Runs without the flag keep the skill at that recorded commit.

```bash
ant apply --upgrade
```